Always-on mode keeps a self-hosted worker for Claude Managed Agents (beta) running as a long-lived process that polls the queue continuously. A worker is the process you deploy to claim session work. Every request this process makes is an outbound HTTPS request, so you don't expose an endpoint to Anthropic. The mode is available in the `ant` CLI worker and in the SDK workers for Python, TypeScript and Go.